Anyone who wants to watch keynotes, demos, or conversations with the teams that build Claude can replay recordings made at the 2026 event in Tokyo. The material was captured at Code w/ Claude 2026 Tokyo and is described on claude.com as ready to replay after the event.